**Q: New to this. If I move from Claude Opus 5 to Claude Fable 5.2, do I have to relearn the API? What stays the same?**

The foundation is unchanged. Claude Fable 5.2 works with the same Messages API and tool use patterns as Claude Opus 5, and the migration starts with the model ID, shown here in Python:

```python
model = "claude-opus-5"  # Before
model = "claude-fable-5-2"  # After
```

The context window is still 1M tokens, maximum output is still 128k tokens, and the prompt caching minimum remains 512 tokens. Mid-conversation system messages carry over, as do the restrictions on prefill and sampling parameters. Some things do differ: for example, Claude Fable 5.2 returns a 400 error for disabled thinking and for forced `tool_choice`.